**Does the listing for Claude's Investment Banking plugin really show four example uses? Which ones?**

Yes, four are named on the Claude marketplace listing for the Investment Banking plugin, each paired with a sample prompt. CIM Builder drafts a Confidential Information Memorandum (CIM). Strip Profile generates a strip profile of a company, with the example asking for one page for a pitch book. Merger Model runs an accretion/dilution analysis, shown for a $5B all-stock acquisition. Buyer List builds a universe of strategic and financial buyers, shown for a B2B SaaS company. The listing introduces all four under the heading "You can use Investment Banking to:".